Under `read:compliance_user_data`, an Enterprise Admin API key reads both content and records about people in Claude Enterprise. The content is chats, files, projects, artifacts, and session transcripts. The people records are organization users, group members, and user preferences, the last of which is in beta. As a Compliance API scope, it has effect only while the Compliance API is on.